A small logistics company wants a background assistant that reviews changes to its route-planning code. The developer, working in Go, has a sandbox set up but can't tell what to call to get work started.

Claude Managed Agents (beta) fits, and its minimal Go flow takes two steps. First comes the agent, a reusable and versioned definition created with `client.Beta.Agents.New`. Second comes a session, started with `client.Beta.Sessions.New`, which points at that agent and at an environment that already exists. Each call returns a result plus an `err` that has to be checked.

```go
agent, err := client.Beta.Agents.New(ctx, anthropic.BetaAgentNewParams{
    Name:  "Route Reviewer",
    Model: anthropic.BetaManagedAgentsModelConfigParams{ID: "claude-opus-5-6"},
})
if err != nil {
    panic(err)
}

session, err := client.Beta.Sessions.New(ctx, anthropic.BetaSessionNewParams{
    Agent:         anthropic.BetaSessionNewParamsAgentUnion{OfString: anthropic.String(agent.ID)},
    EnvironmentID: environment.ID,
})
if err != nil {
    panic(err)
}
fmt.Println(session.ID)
```

Agent creation belongs in setup; later sessions reuse the stored ID.